**My screenshot tool sometimes breaks, and I'd love for the model to actually see a picture of what went wrong. What can I put in the error I throw?**

`ToolError` in the Anthropic TypeScript SDK, imported from `@anthropic-ai/sdk/resources/beta/messages`, takes one of two arguments. The first form is an array of content blocks, which lets you pair an explanation with an image. Here `errorScreenshot` is your own base64 PNG data:

```ts
throw new ToolError([
  { type: 'text', text: 'Failed to screenshot the page' },
  { type: 'image', source: { type: 'base64', data: errorScreenshot, media_type: 'image/png' } },
]);
```

The second form is a simple string:

```ts
throw new ToolError('Invalid input: URL must start with https://');
```

The beta tool runner returns the content to the model with `is_error: true`. From a browser or computer toolset, only the text blocks are sent.